**Package mirror** and **Organization package mirrors** are the two places to save the addresses of an organization's package mirror for Claude Science. On Pro, Max, and Ultra plans, open **Science** in the Claude desktop app sidebar and fill in **Package mirror** under **Your computer**; if the sidebar doesn't show **Science**, look in **Settings > Capabilities**. On Team and Enterprise plans, an Owner opens **Organization settings > Capabilities** and, under **Code execution**, selects **Add** next to **Organization package mirrors**.